To find the API key of a self-hosted Claude Managed Agents server that was started on the in-memory store with no key configured, read its log. The log gives the path of a file, and that file contains a key that the server generated for itself. This happens when `store.backend` is `memory` and `server.api_key` (environment variable `CMA_SERVER__API_KEY`) has no value. A server on `store.backend: postgres` is different, since it requires the setting unless `auth.refuse_server_api_key` is `true`.